When Omar needs a hypothesis for an odd result in his zebrafish screen, his habit is to open Claude immediately and take whichever explanation reads best. Lately he has noticed he struggles to say whether those explanations are any good.

The Claude Academy course AI Fluency for Scientists (beta) advises a different order for work like this. When the thinking is the point, a person should do their own thinking first and bring in the AI second. Two reasons are given: the scientist will see things the AI can't, and will judge the AI's answer better. Omar would write down his own candidate explanations before opening a chat, and only then ask Claude and compare its answer with his notes.